**Two uses for a retained Activity Feed export**

A saved export of Access Transparency events does two jobs. It can be checked against the transparency log (beta) whenever you like, showing that your copies are still committed under the current checkpoint. It is also the baseline for a fresh export of the same range, a comparison you make yourself because the file check does not go back to the Activity Feed. The command that accepts the saved export as input is `axt-verify events FILE`.